**`reference.duckdb` and `reference.meta.json`**

`reference.duckdb` is the DuckDB file in which the fraud-detection skill of Anthropic's anthropics/healthcare repository keeps every reference table, each as a named table. Its path is:

```
~/.claude/data/healthcare/fraud-detection/data-cache/reference/<q>/reference.duckdb
```

A sibling file, `reference.meta.json`, records provenance: sourceUrl, release, rows and fetchedAt. The parent directory `~/.claude/data/healthcare` is a default that the environment variable `$CLAUDE_HEALTHCARE_DATA` overrides.